Bids at a construction-estimating firm take an agent hours: it reads drawings, builds cost sheets and splits electrical, plumbing and framing among helper agents. The developer keeps patching home-made code that saves the transcript, tracks intermediate files and coordinates the helpers.

Claude Managed Agents is built for complex, long-running agents like this one. It is a prebuilt agent harness, the machinery around the model that keeps an agent working, and it runs on managed infrastructure. Anthropic runs the tool loop and the multiagent orchestration, which covers the coordination code. Sessions keep history and files, which covers the saved transcript and the cost sheets. On the Messages API these jobs fall differently: the developer manages the conversation history and writes the tool loop. That API is the better fit for single-turn responses and low-level control, neither of which the estimating firm is after.